**Checklist for our own setup when ZDR won't activate**

*Q:* What should a platform verify internally when an end customer's zero data retention (ZDR) status on their Claude API user profile isn't `active`?

*A:* After asking the customer about their application and profile link, confirm these prerequisites:

- The organization serving end customers has a Legacy ZDR arrangement.
- Anthropic approved your company for Enterprise Frontier Safeguards.
- The organization creating user profiles and links is on the Claude API, set to **Customer use**, and without HIPAA readiness.
- You have an admin who can accept the terms.

Then verify that the Platform Zero Data Retention terms were actually accepted, since the Enterprise Frontier Safeguards terms don't replace them. Finally, confirm that the user profile's `access_type` is `application`.